`agent.version`, an integer in the Python SDK, identifies one immutable revision of a Claude Managed Agents agent. Passing it in an object of type `agent` pins the new session to that revision:

```python
session = client.beta.sessions.create(
    agent={"type": "agent", "id": agent.id, "version": agent.version},
    environment_id=environment_id,
)
```

The string shorthand `agent=agent.id` carries no version number, and a session created that way uses the agent's latest version.